Porting the Claude Managed Agents (beta) workflow-following loop from Python to TypeScript changes what `break` does. Within Python's `match event.type`, it leaves the enclosing `for` loop with no label involved:

```python
for event in stream:
    match event.type:
        case "session.status_terminated":
            break
```

Copied unchanged into `switch (event.type)`, the statement merely moves on to the next event. The TypeScript version therefore writes `loop: for await (const event of stream)` and ends the iteration with `break loop`, both on termination and on an `end_turn` idle with no run open.